**The `sed` frontmatter command and its `---` assumption**

The command `sed -n '/^---$/,/^---$/{ /^---$/d; p; }'` extracts YAML frontmatter from a Claude Code plugin's settings file, but it assumes the file has exactly two `---` markers. A markdown body can contain its own `---` lines. For pulling out the body, the plugin-dev plugin-settings reference therefore recommends an `awk` command that copes with `---` appearing there:

```bash
awk '/^---$/{i++; next} i>=2'  # For body
```